**Clear Street Studio: what the connector covers**

Clear Street Studio is a connector listed in the Claude marketplace. It links Claude to a user's Clear Street accounts so that the user can ask about their portfolio and activity in plain language instead of pulling reports. The listing summarizes its scope as "holdings, positions, orders, trades, and P&L and more," where P&L stands for profit and loss, and it sorts the capabilities into five areas.

The first area is holdings and P&L. A user can view custodial holdings, real-time holdings and P&L summaries, and these views extend across the user's accounts.

Positions, orders and trades form the second area. Through the connector, a user can look up positions, orders and executions. The lookups include event contracts and digital asset orders.

Account activity is the third. The connector searches activity over a date range, either for an account or for a legal entity.

The fourth area is securities lending, where three things can be checked: locate orders, available inventory and the easy-to-borrow list.

Reference data completes the set. Here the connector lists the accounts and entities that the user has access to.

Accounts and entities recur through these areas as two levels of inquiry. An activity search can target either one, and the reference data covers both.